The `anthropic_beta_claude_tag_slack_channel` resource makes no exception, when Terraform destroys it, for channels that were set up some other way. Destruction removes the Slack channel from Claude Tag and deletes its settings, sessions, memory, and other Claude Tag data regardless of whether Terraform did the original setup. An imported channel loses the same data as any other. The removal is permanent. This resource belongs to Anthropic's Terraform provider and works through the beta Claude Tag API, which only Claude Enterprise organizations can use.